**I expected `tools` on a retrieved Managed Agent to be a flat list of tool names. How is it really laid out, and where would a permission setting show up?**

In the sample response of the beta Claude API endpoint Get Agent (`GET /v1/agents/{agent_id}`), `tools` is an array whose single entry is a toolset object, not a name:

```json
{
  "tools": [
    {
      "configs": [],
      "default_config": {
        "enabled": true,
        "permission_policy": {
          "type": "always_ask"
        }
      },
      "type": "agent_toolset_20260401"
    }
  ]
}
```

The toolset's type is `agent_toolset_20260401`. It carries a `configs` array, empty in this sample, and a `default_config` object. The permission setting is at `default_config.permission_policy`, where the sample's type is `"always_ask"`, next to `enabled`, which is `true`.